Malware-analysis notes pile up faster than an incident-response team can read them, so its developer builds a Claude-based assistant and plans to use the Cyber Verification Program. The company has two workspaces available: an older one on Legacy ZDR (ZDR stands for Zero Data Retention) and a newer one that writes to company-owned storage. The developer has to choose between them.

The newer workspace uses Enterprise Frontier Safeguards (EFS), a beta ZDR offering for eligible organizations. EFS works with the Cyber Verification Program on some platforms, so the developer confirms that the team's platform is one of them. With Legacy ZDR, the organization needs a data retention exemption that covers the program. An exemption counts only if it covers the Cyber Verification Program, and without one the older workspace isn't an option for it.